**Adaptation recipe: from terminal printing to two separate outputs**

Suppose a Python program prints Claude's thinking summary and answer to a terminal, and you now want each one stored in its own list for display elsewhere. Start from this working version, written with the Anthropic Python SDK for Claude Opus 5.6:

```python
import anthropic

client = anthropic.Anthropic()
prompt = "Which is longer: three 50-minute classes or two 80-minute classes?"

with client.messages.stream(
    model="claude-opus-5-6",
    max_tokens=16000,
    thinking={"type": "adaptive", "display": "summarized"},
    messages=[{"role": "user", "content": prompt}],
) as stream:
    for event in stream:
        match event.type:
            case "content_block_start":
                print(f"\n[{event.content_block.type}]")
            case "content_block_delta":
                delta = event.delta
                match delta.type:
                    case "thinking_delta":
                        print(delta.thinking, end="", flush=True)
                    case "text_delta":
                        print(delta.text, end="", flush=True)
```

If Claude thinks, this prints `[thinking]` and the summary, then `[text]` and the answer. If Claude skips thinking, the output begins at `[text]`.

**Step 1.** Create `summary_parts = []` and `answer_parts = []` before the `with` statement.

**Step 2.** Replace the two inner `print` calls and leave the test on `delta.type` alone, because the field to read changes with the type:

```python
match delta.type:
    case "thinking_delta":
        summary_parts.append(delta.thinking)
    case "text_delta":
        answer_parts.append(delta.text)
```

Summary text lives in `delta.thinking`, and answer text lives in `delta.text`.

**Step 3.** Treat an empty `summary_parts` as an acceptable outcome, since the thinking block is optional.

**Step 4.** Use the lists for display only. They hold no signature, the piece of a thinking block that streams at the very end. For a follow-up turn, have the SDK's helper build the final message so the signature survives.